Wrapping up a task prematurely as the context limit approaches is something Claude 4.6 and later models and Claude Haiku 4.5 might sometimes do. If the agent harness compacts context or permits saving it to external files, as in Claude Code, the prompt can say so in three points: compaction happens automatically, token budget worries are no reason to stop early, and progress and state belong in memory before the window refreshes. Together these form a prompt for managing context limits.